**`status` of a Compliance API remote session**

`status` is a string that gives a remote session's lifecycle state in the Compliance API's `GET /v1/compliance/apps/sessions/remote` response. Remote sessions are Cowork sessions that run in Anthropic-managed cloud environments. Four of the values, `active`, `paused`, `archived` and `failed`, are the lifecycle states that the owning product surface exposes. A fifth, `pending`, is a brief transient state. Clients should treat any unrecognized value as an unknown state rather than an error.